Multi-pipe queries, grouped aggregations, multiple aggregations, math, joins or subqueries, and post-aggregation filters all go beyond simple gcQL, the form in which queries for groundcover's read-only public query tools are composed. When a query against those tools needs one of these constructs, the groundcover plugin in the Claude plugin marketplace on claude.com has a component meant for composing it. That component is named `gcql-advanced`.